**Q: Is there a way to get Zoom events quickly without exposing a public URL on our side?**

Yes, through WebSockets. According to the `zoom-general` skill in the partner-built Zoom plugin for Claude, hosted in the anthropics/knowledge-work-plugins repository, the `zoom-websockets` path receives event notifications over a persistent WebSocket connection. Compared with webhooks, which send an HTTP POST to a public endpoint you run, it has lower latency and no exposed endpoint. The trade-off is a more complex setup. The skill rates `zoom-websockets` best for real-time, security-sensitive use, while webhooks remain its pick for most use cases.